**`mid-session refresh did not rotate`**

Claude Desktop records this message in `main.log` when a managed MCP server's identity provider refuses a token refresh with an error that Claude Desktop treats as temporary. The `reason` holds an OAuth error code such as `invalid_request`. Because the error counts as temporary, Claude Desktop keeps retrying and doesn't ask the user to sign in again, so the server shows as connected while its tool calls fail. Look up the refused request in the identity provider's sign-in log and correct what it reports.